**Q: I found SEP-986 about MCP tool names. Can I treat it as the rulebook for naming tools on my server?**

Treat it as history, and check the live spec before you ship. SEP-986, titled "Specify Format for Tool Names", is a Standards Track proposal for the Model Context Protocol (MCP). kentcdodds created it on 2025-07-16, and it has since reached Final status. It is now preserved as a record of the design as it was accepted, and any protocol changes made after finalization do not appear in it. For the requirements that actually bind tool names today, the current MCP specification and its changelog are authoritative. SEP-986 remains useful for understanding why the naming rules look the way they do.